**`server_tool_use.web_search_requests`**

`server_tool_use.web_search_requests` gives the number of web searches for a result in the messages usage report, which Anthropic's Admin API serves at `usage_report/messages`. The count is nested: `server_tool_use` is an object on each result, and `web_search_requests` is a field inside it. In Python, where `result` is one entry from a time bucket's `results` list, chained `get` calls return zero if either level is absent:

```python
web_search_requests = result.get("server_tool_use", {}).get("web_search_requests", 0)
```